A teacher does not have to name OpenSciEd in the latest message to be treated as a user of that curriculum. Terms such as anchoring phenomenon, driving question, consensus model or "figuring out" are enough, as is context that makes its use probable, or the name "OpenSciEd" or "OSE" at any point in the conversation. Under the curriculum detection rule in `references/science.md` of the `k12-lesson-plan-creation` skill (anthropics/k12-teacher-skills), Claude marks such a teacher "OSE-confirmed" and otherwise uses "not OSE-confirmed".